An MCP server or a claude.ai connector can ask for authentication in the middle of a tool call. To handle that moment, Anthropic gave Claude Code a prompt that asks the user to sign in when such a request arrives. This sign-in prompt for MCP servers and claude.ai connectors first shipped in version 2.1.349, according to the Claude Code changelog.